**The second attempt succeeds only with new tokens**

The second attempt is the one immediate retry that Linked billing (Claude Platform OAuth, beta) allows after a token refresh that might have worked. It has one good result: `auth.claude.com` returns new tokens, which you store and use to the exclusion of any others. Everything else counts as failure, whether that is a different response, no answer, or a request that couldn't go out in time. After a failure, never send that refresh token again. Stop refreshing the customer and link them again.